Who can see what is stored in a memory store on Claude Platform on AWS? The AWS IAM action `aws-external-anthropic:GetMemoryStore` gives read access to store metadata, all memories and the history of memory versions. A principal can hold that action without it being named in a policy, since a `Get*` wildcard includes it. Three managed policies grant it in that way: `AnthropicInferenceAccess`, `AnthropicLimitedAccess` and `AnthropicReadOnlyAccess`.